**What changed about thinking between Claude Sonnet 5 and Claude Sonnet 5.5?**

*I'm reviewing our migration PR. It only swaps the model ID. We send thinking as `"disabled"` for quick replies, and we store thinking blocks. Anything the author missed?*

Two thinking changes from the September 28, 2026 launch of Claude Sonnet 5.5 could break code written for Claude Sonnet 5.

First, turning off up-front thinking required a different value in place of `"disabled"`, and it applied at `high` effort or below:

```
thinking: {"type": "between_tools"}
```

Check the effort level on those requests along with the new type.

Second, thinking blocks were tied to the model and the conversation. Since you store them, review any code that reuses a block outside the model and conversation it came from.